**Why a session with runs can overshoot its budget**

Spending in a Claude Managed Agents session (beta) can end up slightly past the budget when workflow runs, which execute agent-written programs across many threads, are open. Threads finish whichever model request they had already begun, so the overshoot can be one request per working thread. With 20 threads working in a run, for example, 20 requests can still complete. All open runs pause at that point. The session goes `idle` and reports `requires_action` when a tool call is also waiting, and otherwise reports `budget_reached`.